**Conditions for the vault and review demos**

Asking for a full itinerary, not a single fact, is what the multi-agent review requires, and having a real conversation already under way is what makes the vault demo land. Those are steps 4 and 2 of a four-step sequence, with the `agent_with_overrides` model picker between them as step 3. The steps are meant to be done in order, and they come from the README of the road trip planner, Anthropic's Claude Managed Agents quickstart, whose setup walkthrough points to them after `npm run dev`.